Developers who want to build multimodal AI applications on a declarative table framework can find a plugin for that work in the Claude marketplace on claude.com. The plugin is called Pixeltable, the same name as the framework it supports. Its purpose is to help users construct such applications using Pixeltable's tables and the computed columns defined on them.